**Q: My report treats `permission: "unknown"` as no access to the connector. Safe assumption?**

It isn't, and you should change it. On the List Connector RBAC Roles endpoint of the beta Connectors API for Claude Enterprise, `unknown` must not be read as `blocked`. The value `blocked` states that the RBAC Role does not grant the connector, whereas `unknown` means the endpoint did not determine the role's access at all.

There are two causes: the role holds more permissions than this endpoint reads, or the role was no longer found when its permissions were read. Keep `unknown` as a separate state in your report. Reading the page again is the first step, followed by the List RBAC Role Permissions endpoint if the value stays.